`anthropic.claude-opus-4-8` is the model ID for Claude Opus 4.8 on Amazon Bedrock. A second ID, `global.anthropic.claude-opus-4-8`, identifies the same model on Amazon Bedrock (bedrock-runtime). The two differ only in the leading `global.` segment, and both differ from the plain `claude-opus-4-8` that the Claude API uses.

```
Amazon Bedrock:                    anthropic.claude-opus-4-8
Amazon Bedrock (bedrock-runtime):  global.anthropic.claude-opus-4-8
```